**Charging code execution to a linked customer**

*Our agent uses billable code execution through the Claude API. Can it run on the customer's Linked billing token like the rest of its calls?*

It can't: requests that use billable code execution can't bill a customer, so send them as your operator service account.

The customer's OAuth access token is accepted in just these places: `/v1/messages`, `/v1/chat/completions`, `/v1/messages/count_tokens` and the Models endpoints. Any other request goes out under the operator service account, and so does any request that you pay for yourself. Linked billing sits within Claude Platform OAuth, a Beta Service, where endpoints and parameters can change.